Integrations, which connects apps and tools to Claude, and Research, which has Claude investigate a request and deliver a report, reached more plans in an update that Anthropic dated June 3, 2025. As of that update, both were available on the Pro, Max, Ultra, Team and Enterprise plans. Web search was available globally on all Claude plans.